Local files are left alone by Delete project. Sessions in a project in claude.ai's new projects experience can leave files in two places that this Compliance API endpoint does not clean up: users' computers and self-hosted runners. A Claude Enterprise organization that deletes the project will find that files in either location remain, even when the call succeeded with a 200.